**I assumed an LLM judge passes anything that's half right. Did the judge in the Claude Cookbook RAG guide actually fail partial answers?**

It did. The end-to-end evaluation recorded in the Claude Cookbook guide "Retrieval augmented generation" (July 2, 2024) used Claude 3.5 Sonnet as judge and gave a true/false verdict per question. An answer was marked false when it left out a key element of the reference Correct Answer or swapped in substantively different information.

As a case of omission, one answer named the Claude Cookbooks as an interactive learning resource but missed the second required item, the Developer Console, and failed. As a case of substitution, another answer offered the API Quickstart and Workbench where the reference said claude.ai and the web Console, and it failed too.